It is late in the month, and an engineering director asks the company's systems administrator to give one developer a higher Claude spending cap. The administrator works from a terminal and wants a single command.

The Claude Enterprise Admin API covers this. It is in public beta for organizations on Enterprise plans with usage credits enabled. The Primary Owner creates an Admin API key with the `write:spend_limits` scope, and the administrator passes it in the `x-api-key` header:

```bash
curl -X POST "https://api.anthropic.com/v1/organizations/spend_limits" \
  -H "x-api-key: $ANTHROPIC_ADMIN_KEY" \
  -H "content-type: application/json" \
  -d '{"scope": {"type": "user", "user_id": "user_01AbCdEfGh"}, "amount": "75000"}'
```

`scope` identifies the member by user ID. `amount` is a string in minor units, so `"75000"` means $750 for an organization billed in USD. With `period` omitted, the limit is monthly. The key should never be shared publicly or checked into source control.